The `Completion` types belong to Text Completions, the older prompt-string interface of the `anthropic` Python SDK, and version 1.x removes them. They leave together with `client.completions.create()` and two constants used to mark turns in a prompt, `anthropic.HUMAN_PROMPT` and `anthropic.AI_PROMPT`. The removal is not limited to the main client: `AnthropicBedrock` loses Text Completions too. The 0.x import below no longer works in 1.x, and the code that depended on it moves to `client.messages.create()`.

```python
from anthropic import AI_PROMPT, HUMAN_PROMPT
```